**Tool Reference: The Common Room Connector for Claude**

Common Room, tagged "Your GTM Copilot" in the Claude marketplace, is a connector plugin whose listing says that it places buyer intelligence inside Claude and allows the user to act on it. The listing names 14 tools, and each name begins with the prefix `commonroom_`. Grouping them by the verb that follows the prefix makes the set easier to remember.

Four tools use the verb `list`:

```
commonroom_list_objects
commonroom_list_action_destinations
commonroom_list_action_logs
commonroom_list_workflows
```

Two use `get`:

```
commonroom_get_catalog
commonroom_get_message_drafts
```

Four more form two pairs of `create` and `update`, one pair for objects and one for segments:

```
commonroom_create_object
commonroom_update_object
commonroom_create_segment
commonroom_update_segment
```

The remaining four each have a verb that no other tool shares:

```
commonroom_submit_feedback
commonroom_enroll_in_sequence
commonroom_push_contacts
commonroom_query_analytics
```

Some patterns cut across these groups. The word "object" occurs in three names, plural in `commonroom_list_objects` and singular in `commonroom_create_object` and `commonroom_update_object`. The word "action" occurs in two, `commonroom_list_action_destinations` and `commonroom_list_action_logs`. Segments have a create tool and an update tool, and no other tool name mentions them. The listing's own order opens with `commonroom_get_catalog` and closes with `commonroom_query_analytics`.